**Q: We're a tiny shop and personality matters a lot. Can I list "Culture fit" as one of my hiring-screener criteria?**

A: Not in those words. The rubric reference for the hiring-screener skill in Anthropic's Small Business plugin says "Culture fit" is not a criterion. It describes the phrase as the place unexamined preference hides and says it will not survive being read aloud. The replacement is whatever you, the owner, actually mean by it, stated as behavior. The example offered is "Has worked in a small team without a dispatcher, self-directed on route."